`pulumi-arm-to-pulumi` is the Azure migration skill in the Pulumi plugin for Claude. It converts or migrates Azure ARM templates, Bicep templates or code to Pulumi, where ARM stands for Azure Resource Manager. The skill's scope also includes importing Azure resources that already exist, in addition to translating the templates or code.